**Q: The workspace list from the Claude Tag API has a `next_page` field and two IDs per entry. What do I do with each before setting up a channel? Python.**

The response has the shape `{"data": [...], "next_page": ...}`. In the Python SDK you can leave `next_page` alone, since iterating over the result pulls further pages when they're needed:

```python
import anthropic

client = anthropic.Anthropic()

for workspace in client.beta.organization.claude_tag.slack_workspaces.list():
    print(workspace.slack.workspace_id)
```

Of the two IDs, channel setup wants `slack.workspace_id`, which is Slack's own identifier and looks like `T01ABCD2EFG`. The top-level `id` starting with `slws_` is this API's ID for the workspace and isn't the value to copy for that step. The API is in beta and limited to Claude Enterprise organizations.